# Design note: keeping Google credentials inside a Claude Tag connection

A Claude Tag Google Cloud identity connection stores no service account key. Claude exchanges a short-lived token at your workload identity pool and acts either as the federated identity itself or as a dedicated service account. IAM grants can undo this design if they let Claude obtain a Google credential that works outside Claude, and there are two routes to watch.

**Minting a credential directly.** When Claude acts as the federated identity with no service account, withhold every permission that produces credentials. Examples are `iam.serviceAccounts.getAccessToken`, `iam.serviceAccounts.signJwt` and the ability to create service account keys. The form with a service account is the planned exception: it grants one permission of this kind intentionally, and only on a single service account.

**Running code as a service account.** This route matters in both forms and for both identities. If Claude can start its own code under a service account, say on a virtual machine, that code can fetch a credential. A key permission to look for is `iam.serviceAccounts.actAs`, found in the **Service Account User** role (`roles/iam.serviceAccountUser`), which allows Claude to attach a service account to a workload it is able to create. It is easy to assume that acting as a service account requires it, but that form of the connection works without it.

**Basic roles.** Google Cloud's **Owner**, **Editor**, **Admin** and **Writer** roles each bundle `iam.serviceAccounts.actAs` together with `aiplatform.customJobs.create`, the permission for running custom training jobs. Granting any of the four to the federated identity or to the service account opens the code-running route, so choose narrower roles and check each one's permission list before granting it.